The Seats page in the tenant admin portal of Claude for government shows number fields under each organization's name. A tenant administrator edits those fields to change the organization's seat allocation and then clicks that organization's **Save** button. An accepted save takes effect immediately. Where an account shows **Managed by** and an organization's name instead of fields, that organization's Primary Owners manage the seats.